One hour to 90 days is the range of lifetimes that a file can be given when it is uploaded to the Claude Files API. In whole seconds, that is 3,600 through 7,776,000, and the clock starts at upload. C# code passes the number as `ExpiresInSeconds` on `FileUploadParams`; the call below, for Anthropic C# SDK 12.41.0 or later with no beta header, chooses 86400 seconds, one day.

```csharp
var temporary = await client.Files.Upload(new FileUploadParams
{
    File = File.OpenRead("doc.pdf"),
    ExpiresInSeconds = 86400,
});
```